`client.files.upload` sends a file to the Claude Files API from the Anthropic Python SDK (version 0.124.0 or later, no beta header). It returns an object whose `id` attribute is the file ID and whose `size_bytes` attribute is the size in bytes. Passing `file=Path("report.pdf")` is an alternative to the tuple shown here.

```python
import anthropic

client = anthropic.Anthropic()

uploaded = client.files.upload(
    file=("report.pdf", open("report.pdf", "rb"), "application/pdf"),
)
print(f"File ID: {uploaded.id}")
print(f"Size: {uploaded.size_bytes} bytes")
```